A grant-writing tool compares one lengthy proposal against the criteria of seven funders. To avoid paying full price for the proposal seven times, its developer runs the first comparison to completion and only then starts the others, which keeps users waiting longer than necessary.

Claude API prompt caching allows a shorter wait. A cache entry, the stored copy of a shared prompt prefix ending at a `cache_control` marker, is readable as soon as the first response begins streaming. The fan-out therefore has three steps:

1. Send 1 request.
2. Wait for its first streamed token, not the complete response.
3. Launch the remaining N-1 requests, six in this case.

Those six read the entry that the first request just wrote. The pause cannot be dropped altogether: seven requests fired together would all pay full price, since an entry still being written is unreadable.